For a daily or month-end reconciliation run in which the general ledger has to be checked against the subledger across asset classes for one trade date, three things need to happen: mismatches, called breaks, are found, each is traced to a root cause, and the exception report is routed for sign-off. In Claude's GL Reconciler plugin, the marketplace listing assigns this sequence to the component named gl-reconciler.